`GetEnvironment` is the IAM action on Claude Platform on AWS that authorized one endpoint when it became available there on June 10, 2026. The endpoint lists the pending work for a self-hosted sandbox:

```
GET /v1/environments/{id}/work
```

A caller on Claude Platform on AWS that needed to list a self-hosted sandbox's pending work relied on this action for authorization.